The Delegation-Diligence loop and the Description-Discernment loop are the two groupings inside the 4D Framework for AI Fluency, as taught in Claude Academy's AI Fluency for K-12 Educators course. Each loop pairs two of the framework's four competencies. The Delegation-Diligence loop guides higher-level decisions about when to use AI. The Description-Discernment loop guides effective day-to-day interactions with AI systems.